**Worked example: three answers that failed a RAG evaluation**

The Claude Cookbook guide "Retrieval augmented generation" (July 2, 2024) recorded an end-to-end evaluation in which Claude 3 Haiku generated answers from a knowledge base of Claude documentation and Claude 3.5 Sonnet judged each Generated Answer against a reference Correct Answer. Three `false` verdicts illustrate the two failure types: leaving out a key element, and swapping in substantively different information.

**Case 1: half of a two-part answer.** The reference named two main interactive ways to learn to use Claude: the Claude Cookbooks, and the Developer Console with its prompt generator tool. The Generated Answer included the Cookbooks but pointed to documentation and a "More Resources" listing in place of the Developer Console. One correct item out of two required items was marked incorrect.

**Case 2: different items altogether.** According to the reference, users could experiment with Claude through claude.ai and Anthropic's web Console. The Generated Answer offered the API Quickstart and Workbench. Claude 3.5 Sonnet treated this as a material difference, since neither of the two methods in the reference appeared.

**Case 3: the wrong level of nesting.** For a text `content_block_delta` event in Claude API streaming, the reference listed `index` and `delta` as the two required fields, with `type` and `text` contained in `delta`. The Generated Answer named `type` and `text` as the required pair. The judge rejected it for missing `index` and for promoting nested fields to the top level, calling this a structural difference and not a wording variation.

Case 1 is an omission, Case 2 is a substitution, and Case 3 has elements of both.